A developer maintains a language-tutoring app whose conversation history is typed with one general message type. After upgrading the Anthropic SDK to a major version that uses Claude API version `2026-10-21`, such as Python 2.0.0 or TypeScript 1.0.0, she sees type errors and wonders whether the request format changed.

It did not: the SDK sends requests with the same fields and values as before for these messages. What changed is how the types are organized. `MessageParam` used to be a single type for every role. It is now a union, meaning a value is one of `UserMessageParam`, `AssistantMessageParam` or `SystemMessageParam`. The beta type follows the same pattern, with `BetaMessageParam` divided into `BetaUserMessageParam`, `BetaAssistantMessageParam` and `BetaSystemMessageParam`.

She keeps the union name for the mixed history and names a role's own type where the code deals with only that role.